Following a sales demo, the maker of a ski-rental inventory bot runs a teardown script. Its first line removes the demo's runtime setup, and its second removes the sample conversation that ran there.

That order conflicts with a rule of Claude Managed Agents. An environment, the configured setup in which sessions run, can be deleted only if no sessions reference it. The demo session still references this one, so the session has to go first. In the Ruby SDK:

```ruby
client.beta.sessions.delete(session.id)
client.beta.environments.delete(environment.id)
```

Each call takes the ID of the object being removed. If the demo created several sessions in the environment, the condition applies to all of them. For an environment whose sessions should remain, `client.beta.environments.archive(environment.id)` is the alternative: it makes the environment read-only while existing sessions continue.